**Lab exercise: trace a Claude Managed Agents run on paper**

*Scenario.* You want Claude to clean a messy CSV file and compute totals using Claude Managed Agents (beta). Before writing code, put these five cards in order and say what each one does.

- Card A: send the message "clean this data and total it by month"
- Card B: create an environment
- Card C: start a session
- Card D: send "group by quarter instead"
- Card E: create an agent

*Solution.* Cards E and B come first, followed by C, A and D.

**E and B.** A session is a running agent instance, and it references both an agent and an environment, so both have to exist beforehand. The agent carries the model, system prompt, tools, MCP servers and skills. For the environment, the Anthropic-managed cloud sandbox fits this job: it is a secure sandbox with packages already installed and network access.

**C.** The session starts and points at the two configurations.

**A.** The instruction travels as an event. Events are the messages that pass between your application and the agent, including user turns, tool results and status updates. Claude then runs tools autonomously, and results arrive over a server-sent events (SSE) stream.

**D.** This card can be played while Claude is still working. An additional user event guides the agent during the run, with no need to wait for the monthly totals to finish. If the whole approach is wrong, the application can interrupt the agent to change direction.

*Extension question.* A second CSV file arrives tomorrow. Do you repeat card E? You do not. The agent was created once, and a new session references the same agent ID.